Marcus has copied a URL from Claude into his company's Amplitude settings, returned to Claude, and clicked "Test connection." The test fails.

He is configuring Claude-issued auth, the beta identity source in Enterprise-managed auth (Claude Team and Enterprise plans), where Claude signs members in to a connector under an issuer URL unique to the organization. A failed test calls for three checks:

- The issuer URL must be trusted in the correct workspace of the connected service.
- The tenant ID must be correct. This is the workspace or tenant ID that a service may provide for pasting into the tenant field in Claude.
- The workspace must have an account with Marcus's own email address, since users are matched by email.

Once the test passes, he clicks "Enable and continue" and chooses who gets the connector.